When a plugin delivered through Claude for Government declares an MCP server, Claude Desktop can handle it in either of two ways. A local server runs on the member's own machine, and a remote server is reached through a connection. Suppose a member has the plugin but its local server never starts, or the connection to its remote server fails. The administrator should then look at these settings: **Let members add their own connectors**, **Member-added connectors**, and **Blocked connectors**.